**Q: If we find what looks like child abuse material on our app built on Anthropic's API, I figured reporting it was optional. Is it? And who would we tell?**

For US-based platforms it is not optional. A US-based platform with actual knowledge of apparent child sexual abuse material (CSAM) is legally required to report it to the CyberTipline run by the National Center for Missing & Exploited Children (NCMEC). Platforms can register with NCMEC to gain access to the CyberTipline reporting system, and NCMEC publishes additional legal resources on reporting obligations. If you operate in another jurisdiction, consult the local reporting requirements; INHOPE maintains a directory of national hotlines. This is not legal advice, so ask your own counsel about your specific obligations.